**Q: Doesn't a subagent's hook script have to live in some special Claude Code folder? I'd rather keep it with my other scripts.**

No special folder is required. The validation script for a Claude Code subagent hook can be created anywhere in your project. The requirement is that its path matches the `command` field in the hook configuration. The example `db-reader` subagent declares this `PreToolUse` hook, which runs before Bash calls:

```yaml
hooks:
  PreToolUse:
    - matcher: "Bash"
      hooks:
        - type: command
          command: "./scripts/validate-readonly-query.sh"
```

With that configuration, the script belongs at `./scripts/validate-readonly-query.sh`. If you move or rename the file, update `command` to the new path. On macOS and Linux, the script also has to be made executable with `chmod +x`.